Fine-tuning works through imitation of data. A pretrained language model is trained further on an additional dataset and begins to represent and mimic the patterns and characteristics found there. That effect makes the technique useful for adapting a model to a specific domain, task or writing style. It also calls for care: the fine-tuning data needs careful consideration, as does the potential impact on the model's performance and biases. The Claude API does not currently offer fine-tuning.